**Quality guidelines**

Quality guidelines are a list, written into a prompt for Claude, of the qualities the output should have. They control attributes of the response. For a short story about a character who discovers a hidden talent, they could cover:

- Length constraints: keep under 1,000 words
- Structural requirements: include a clear action that reveals the character's talent
- Content specifications: include at least one supporting character